**Complete and streaming Vertex AI replies through a Claude for M365 gateway**

To get a whole reply at once through a gateway that passes native Vertex AI requests along, the Claude Office add-in posts to a path ending in `:rawPredict`. To get a streamed reply, it posts to the same path ending in `:streamRawPredict`. The part before the suffix is identical in both cases:

```
/projects/{project}/locations/{region}/publishers/anthropic/models/{model-id}
```

An organization's LLM gateway has to expose both POST endpoints when the add-in manifest selects the native Vertex pass-through with `gateway_api_format: vertex`.